**Opting a Claude Messages API request in to caching**

Repeated prompt content on the Claude Messages API is cached once the request opts in, and there are two ways to do so. The quicker one adds `"cache_control": {"type": "ephemeral"}` to the request body itself and is called automatic caching. The other attaches the marker to one or more content blocks, such as this system block, and is known as explicit cache breakpoints:

```json
{
  "type": "text",
  "text": "Always search for relevant documents before answering.",
  "cache_control": {"type": "ephemeral"}
}
```

One marked block is the minimum for the explicit approach.